Letting the model decide how much to think, with effort as the steering control, is common to all five models in Anthropic's comparison for Claude Mythos 5. Four of them have this adaptive thinking always on: Mythos 5 itself, Claude Fable 5.2, Claude Opus 5.6 and Claude Sonnet 5.6. The one whose listing says "Adaptive" and omits "always on" is Claude Haiku 5.5.